**The # memory shortcut, removed in Claude Code 2.0.70**

The # shortcut in Claude Code was a way to make a quick memory entry, and version 2.0.70 removed it. Anthropic's changelog gives the replacement: tell Claude to edit your CLAUDE.md file instead. Separately, the 2.0.70 release improved Claude Code's memory usage by 3x for large conversations.